**Q: Before I pitch MCP tunnels to the person who runs our firewall, which inbound rules should I tell her to add so Claude can get through to our private server?**

None. An MCP tunnel, which gives Claude a path to a private Model Context Protocol (MCP) server, doesn't need inbound firewall rules. The reason is where the connections begin: the tunnel's connections start inside your network, so your firewall doesn't have to admit them from outside. That is also why tunnels suit networks that can't allow inbound traffic from Anthropic's IP addresses.

What you do need is access to the feature. On Claude Platform, MCP tunnels are a research preview that you request access to. For Claude Enterprise, ask your Anthropic account team.